The Groups page in Claude centralized management, the beta console at admin.claude.com for Enterprise plans, holds two kinds of groups: directory groups synced from the identity provider and groups created by hand. Group availability, a control that will let parent owners and admins choose which child organizations can see and use each group, isn't available yet. Until it is, every Enterprise child organization admin can see every group under the parent.